**Making forwarded text harder to confuse with a result**

To lower the chance that Claude reads a forwarded note as the answer to a call still in progress, have your code state who or what the note came from. Also avoid delivering it alone as its own `user` message. These are the two practices for relaying outside messages in Claude Platform applications that use async tools, where Claude keeps working while a call runs. Risky steps still need enforcement in your own code.